**Q: How many sessions can one dream read? Also, why did my IDs come back in a different order?**

Between 1 and 100. When you create a dream with `POST /v1/dreams` (the Claude API's beta job for reorganizing a memory store from session transcripts, header `anthropic-beta: dreaming-2026-04-21`), the `sessions` entry of `inputs` carries a `session_ids` array of `sesn_...` IDs. Each ID may appear only once, since duplicates aren't allowed, and every session must belong to the same workspace as the dream. The reordering you saw is expected, because responses list the session IDs in sorted order regardless of how you sent them. If you compare the response with your request, compare them as sets or sort your own list first.